# Worked example: a marketplace on Managed Agents with commerce-agents

Suppose a team runs a marketplace on a commerce platform that provides its own MCP server for catalog, cart and checkout. The team wants the shopping agent from Anthropic's `commerce-agents` repository as a hosted agent.

**The path.** On Managed Agents, a hosted agent uses the repository's skills and contracts and calls the team's MCP server. The team points the deploy script at the agent's directory:

```bash
scripts/deploy_managed_agent.sh shopping-agent/managed-agents/shopping-agent
```

Adding `--live` performs the deployment. The merchant agent goes through the same script with its `merchant-agent/...` directory.

**The platform's server.** The repository's general pattern is for a backend method to call such a server from the server side. On Managed Agents, the manifest mounts the platform's server beside the role's own server. Provenance gates still stand in front of each write.

**Many sellers.** The backend interface needs no replacement for a marketplace. Seller becomes one of the dimensions a customer can search on. If the team later deploys the merchant agent, it works on behalf of the operator named in the session.

**Checkout.** The shopping agent does not complete a purchase. A checkout card hands the customer off, and on a marketplace it links to one hosted checkout URL for each seller. The URL comes from the backend and is rendered by the host, never passing through the model. A business with its own checkout route links the card there instead.

**Variations.** If the team adds account or contract pricing, the quoted price is the one for the session's account. A business without any checkout could turn the cart off or pass it to a quote, a purchase order or a hosted checkout URL.